# Migrating hand-made agents into version control

Teams often start Claude Managed Agents by hand: an agent built in the Console, an environment made through an SDK, another agent from `ant beta:agents create`. Moving to `ant apply`, the file-based sync command of Anthropic's `ant` CLI (use 2.18.0 or later), takes planning, because the command has no way to adopt those resources. A file that describes an existing Console, CLI or SDK resource produces a second resource alongside the first.

That leaves two choices for each existing resource.

**Recreate it.** Write the file, apply it, and accept the new ID. Application code that starts sessions then needs the ID recorded in `claude-lock.json`.

**Leave it outside and point at it.** A file can refer to a resource that the files don't manage by giving its ID. Here a new deployment uses a freshly written agent file together with an environment that stays unmanaged:

```markdown
---
# deployments/weekly-report.md (reference fields only)
agent: ../agents/reporter.md
environment_id: env_01...
---

Compile this week's report.
```

`env_01...` stands for the real ID. A value that is neither a path to a managed file nor an ID is sent as written.

**Run the first apply from the repo root.** `claude-lock.json` is written in the directory where the command runs. Commit it with the files: it is how every later run finds and updates the resources it created earlier, rather than making new copies.

**Some things have no file to migrate to.** Credentials, uploaded files and sessions are outside what `ant apply` manages. Whatever process creates them today, such as an SDK call to `sessions.create()` or `ant files upload`, stays in place after the migration.